**Our app lets an organizer take a co-editor off a Zoom event. Surely that needs a delete scope?**

It doesn't, according to the granular OAuth scopes reference in the Zoom plugin for Claude (anthropics/knowledge-work-plugins). The Zoom Events API has a single "Add or remove event co-editors" endpoint, and it uses `zoom_events:write:coeditor`, so removal falls under the write scope. Listing co-editors is a separate endpoint that uses `zoom_events:read:list_coeditors`. Both scopes come with an `:admin` variant, `zoom_events:write:coeditor:admin` and `zoom_events:read:list_coeditors:admin`. In the scope names the word is spelled without a hyphen, singular for write and plural for the list.